**I sent a `tool_result` with status `running` and got a 400. How do I know which models allow that?**

Look at `capabilities.async_tools` for the model in the Claude Models API (`GET /v1/models`). That entry reports whether the model accepts async tools, which covers three things: the `wait_20261101` tool, a `tool_result` whose `status` is `running`, and later results delivered for the same tool call. If its `supported` value is false, using any one of the three earns a 400 from that model. A model that accepts async tools reports:

```json
"async_tools": {
  "supported": true
}
```